Domain lists and sandbox network rules both leave search queries untouched on a self-hosted Claude Managed Agents server. With `web_tools.allowed_domains` or `web_tools.blocked_domains` set, each query from `web_search` still goes to the search service. Sandbox network rules don't apply either, because the inference provider runs every search and fetch outside the sandboxes. When queries and URLs must stay under the operator's control, web access through the operator's own MCP server is the alternative.